# Case comparison: a study tool and a deployment bot on Claude Opus 5.6

Two Messages API applications moved to Claude Opus 5.6, and both lost on-screen content without receiving any error. They needed different values for the `display` field of `thinking`.

The shared cause is the default. Claude Opus 5.6 returns empty `thinking` blocks, which conceals its reasoning and its progress updates. A progress update is text between tool calls that runs longer than a sentence or two. Shorter remarks still arrive as `text` blocks.

**The study tool** came from Claude Opus 4.5 with thinking on and showed learners the reasoning summaries. Claude Opus 4.6, 4.5 and 4.1 provide such summaries by default when thinking is on, whereas Claude Opus 5.6 has to be asked:

```python
thinking = {
    "type": "adaptive",
    "display": "summarized",
}
```

With `"summarized"`, summaries of the reasoning and of the progress updates come back mixed together.

**The deployment bot** came from Claude Opus 4.8 and printed the model's narration between tool calls. That model puts all such text in `text` blocks, as do Claude Opus 5, 4.7, 4.6, 4.5, 4.1 and Claude Sonnet 5. An interface built on Claude Sonnet 5.5 with `between_tools`, which returns a summary in each progress update, is exposed to the same silent loss. The bot's operators wanted status lines without reasoning, so `"summarized"` returned more than they needed. They set `"display": "updates"`, which summarizes each progress update and leaves the reasoning hidden. That value is in beta, and requests using it must carry the `thinking-display-updates-2026-08-18` beta header.